Diego maintains an internal dashboard for a translation agency. Each time a colleague switches off a Claude API key, he wants a log line that says which key it was, what it was called and whom it belonged to. He had planned to copy those details in by hand.

The response of the Claude API's Disable API Key endpoint (`POST /v1/organizations/api_keys/{api_key_id}/disable`) already carries them. It returns an `APIKey` object, the record that describes a key, with eleven fields: `type` (always `"api_key"`), `id`, `created_at`, `created_by`, `expires_at`, `key_type`, `name`, `partial_key_hint`, `principal`, `scope` and `status`. For his log, Diego can read `id` and `name` to identify the key, `principal` for the user or service account it acts as, and `scope` for the Workspace or organization it belongs to.